**My app already scans a folder for local Agent Skills. The easy route would be saving skills fetched from MCP servers into that same folder so they show up after a restart. Any problem?**

There is one: the MCP Skills extension (`io.modelcontextprotocol/skills`) forbids it. Hosts MUST exclude cached skill files from filesystem-skill discovery paths, meaning the locations that the host scans to find skills on disk. Store the cache somewhere that scan doesn't reach.

Hosts MUST also preserve the MCP origin of cached files, and this requirement continues after a restart. When your app starts again, it still has to treat each cached file as content that came over MCP. A skill served by an MCP server doesn't become a local skill because a copy of it sits on disk.